Lena, an analyst at an insurance broker, belongs to two company directory groups: the general staff group and a research group. She asks her administrator which set of rules decides what she can use in Claude.

Her organization is on Claude Enterprise and already uses group mappings, which assign roles from identity provider (IdP) groups. Members of IdP groups mapped to the User role follow the organization-level capability settings. Members of IdP groups mapped to "Custom" follow the permissions of the custom roles assigned to their groups in Claude.

At the broker, general staff is mapped to User and research is mapped to "Custom." When a member is in groups across both mappings, "Custom" takes precedence, so Lena's access comes from the custom roles assigned to her groups in Claude. Her administrator can review the mappings in the role mappings section of Organization settings > Organization and access.